**`/claude-api migrate`: a one-line request to Claude Code**

`/claude-api` followed by a migration instruction asks Claude Code to move a project's code to a newer Claude model. The line names the target in plain words, here the latest Claude Opus model. It is entered in Claude Code and is useful, for example, when code for Claude Models on Google Cloud (Google managed) still uses an older model.

```text
/claude-api migrate this project to the latest Claude Opus model
```